**`sensitivity_labels` is a file's own claim (Inference hooks)**

`sensitivity_labels` appears in every file frame, the request that Inference hooks sends to a Claude Enterprise organization's AI security server for an upload covered by a file check (beta). It describes what Anthropic found when it looked for Microsoft Purview sensitivity labels, also called MIP labels. Its contents repeat what the file says about itself and nothing more. Such a label exists only as text inside the file, which means a person who can edit the file can change the label or take it out.